**Q: Can Claude Opus 4.6 write a really long report in one go, or will I need to split the job into pieces?**

It can produce up to 128K output tokens in a response, but large outputs require streaming, so set the request up to stream before asking for something that long. On the input side, Claude Opus 4.6 has a 1M context window, which leaves plenty of room for the report's source material.

If you want the model to reason first, it supports adaptive thinking, and that is the recommended mode. Keep in mind that Claude Opus 4.6 is an older Opus; Claude Opus 5.6 is the current Opus and the default Claude model.